**How do I mark a user as suspended on their Claude API user profile?**

*We suspended an account in our product and want the profile to say so. Got a curl command?*

Set `account_status` inside `external_user_details` with the beta Update User Profile endpoint:

```bash
curl https://api.anthropic.com/v1/user_profiles/$USER_PROFILE_ID \
    -H 'Content-Type: application/json' \
    -H 'anthropic-version: 2026-10-21' \
    -H "Authorization: Bearer $ANTHROPIC_API_KEY" \
    -d '{
          "external_user_details": {
            "account_status": "suspended"
          }
        }'
```

`$USER_PROFILE_ID` is the profile's `uprof_...` ID, and the API key is passed as a bearer token. Only the account status is replaced; the other external user details and the rest of the profile stay as they are. Avoid the legacy `user-profiles-2026-03-24` and `user-profiles-2026-08-18` beta headers here, because `external_user_details` is not accepted under them.